A volunteer coordinator at a community theatre has a spreadsheet of patrons to load into Mailchimp. Some names appear twice, and the column headings do not obviously match the fields in the account. She would like the file checked before anything goes in.

That check is the job of `mailchimp-contact-import-qa`, a skill in the Claude marketplace plugin Mailchimp Skills – Automations.app. As its listing describes it, the skill prepares a Mailchimp contact import or cleanup from a sanitized CSV, a comma-separated file, and validates five things: field mappings, consent provenance (where each contact's consent came from), suppression records, duplicates and safe defaults.

Her mismatched headings fall under field mappings, and her repeated names under duplicates. She exports the spreadsheet as a CSV, sanitizes it since that is the input the skill works from, and gives it to Claude with the plugin added.